**`org:admin` tokens and the five identity resource types**

An `org:admin` token is what the endpoints for service accounts, workspace service accounts, federation issuers, federation rules and federation rule workspaces require. On the Claude API, the Anthropic Terraform provider therefore can't manage these five with an Admin API key, a workspace-scoped Developer API key, or a personal or service account key scoped to the organization. The scope has a ceiling too: certain changes, including managing a federation rule that grants `org:admin`, need the Claude Console.